**If I set the log level of self-hosted Claude Managed Agents to `info`, will I see only info messages and miss the errors?**

You won't miss them. `logging.level` (`CMA_LOGGING__LEVEL`) names the lowest level that the server logs, not the only one. The accepted values are `debug`, `info`, `warn`, and `error`. At `info`, which is the default, `warn` and `error` entries are logged too, and `debug` entries are left out.

The shape of the output is a separate setting, `logging.format` (`CMA_LOGGING__FORMAT`), which accepts `text` or `json` and defaults to `text`. This example for the YAML settings file logs every level as JSON:

```yaml
logging:
  level: debug
  format: json
```